The sandboxed Bash tool in Claude Code has a sandbox with a set of allowed domains, and those domains control Claude Code's network reach. They are set in Claude Code's managed settings, which the organization's platform lead owns. In a Claude Enterprise rollout, this is the same access question that connectors raise (what Claude can reach), applied to the network, so it is worth raising in the same conversation as the connector list.